Marcus tests software for an editor plugin team. He wants one complete, known-good message that asks a Model Context Protocol (MCP) server for its code review prompt with a Python snippet filled in, so that he can compare it with what the plugin actually sends.

The method is `prompts/get`, which a client uses to get a prompt provided by the server. Under MCP specification version 2026-07-28, a full request looks like this:

```json
{
  "jsonrpc": "2.0",
  "id": "get-prompt-example",
  "method": "prompts/get",
  "params": {
    "_meta": {
      "io.modelcontextprotocol/protocolVersion": "2026-07-28",
      "io.modelcontextprotocol/clientInfo": {
        "name": "ExampleClient",
        "version": "1.0.0"
      },
      "io.modelcontextprotocol/clientCapabilities": {}
    },
    "name": "code_review",
    "arguments": {
      "code": "def hello():\n    print('world')"
    }
  }
}
```

Here the required `_meta` object carries the protocol version, the client's name and version, and an empty capabilities object. The `name` field selects the `code_review` prompt, and `arguments` passes the snippet as the string value of `code`.